**Q: I keep tweaking my listener scripts in the email-agent demo. Is there something that notices edits and reloads them for me?**

Yes, `ListenersManager.watchListeners(onChange)`. In the email-agent demo of Anthropic's claude-agent-sdk-demos repository, listeners are TypeScript scripts in `agent/custom_scripts/listeners` that respond to email events. This method watches that directory with `watch` from `fs/promises`. Whenever a file ending in `.ts` changes, it reloads every listener, not only the edited one, and passes the new list of configs to your callback:

```typescript
const watcher = watch(this.listenersDir);

for await (const event of watcher) {
  if (event.filename?.endsWith(".ts")) {
    const listeners = await this.loadAllListeners();
    onChange(listeners);
  }
}
```

The `onChange` callback receives a `ListenerConfig[]`. Changes to files with other extensions do not trigger a reload.